The security-guidance plugin for Claude Code needs Python on your `PATH` and chooses an interpreter in a fixed order of preference. It looks first for the versioned interpreters, `python3.13` through `python3.10`. If none of those is available, it falls back to `python3`, `python`, and `py -3`. The plugin requires Python 3.7 or later overall, and its agentic commit review requires Python 3.10 or later.